**`java.time.OffsetDateTime` and its neighbors in a vault import block**

`java.time.OffsetDateTime` supplies the `expiresAt` timestamp in Java code for Claude Managed Agents vaults (beta), which store MCP server credentials. The Anthropic Java SDK classes come from two packages: `VaultCreateParams` from `com.anthropic.models.beta.vaults`, and the credential and `BetaManagedAgentsMcpOAuth*` parameter classes from `com.anthropic.models.beta.vaults.credentials`.

```java
import com.anthropic.models.beta.vaults.VaultCreateParams;
import com.anthropic.models.beta.vaults.credentials.BetaManagedAgentsMcpOAuthCreateParams;
import com.anthropic.models.beta.vaults.credentials.BetaManagedAgentsMcpOAuthRefreshParams;
import com.anthropic.models.beta.vaults.credentials.CredentialCreateParams;
import java.time.OffsetDateTime;
```